**When eligibility alone is the gate for Claude Opus 5.6**

Your AWS account team is the party to ask about one special case of Claude Opus 5.6 access on Amazon Bedrock. In this case the model is offered exclusively with zero data retention, and only to customers eligible for Enterprise Frontier Safeguards, who have no Enterprise Frontier Safeguards setup to perform for that access. These terms describe how the model is made available in AWS GovCloud (US).